# Parameter Strategy in the Scientific Problem Selection Workflow

Anthropic's Bio-Research plugin, published in the knowledge-work-plugins repository, includes a scientific-problem-selection skill. Its Skill 9, the Meta-Framework, leads a researcher through Skills 1-8 in order. Phase 5 of that workflow is Parameter Strategy (Skill 4), estimated at about 2-3 days.

The phase deals with which parts of a project are held fixed and which are left floating. The researcher first inventories all project parameters and sorts them into fixed and floating. Next comes an assessment of whether the project is over-constrained or under-constrained, followed by the choice of a strategic fixed parameter and a plan for flexibility under contingencies. The work is written up as a 2-page Parameter Strategy Document.

A literature search, called Literature Integration Point 4, supports these choices. It asks how successful projects handled their parameters, which parameter choices led to breakthroughs, and which over-constraints caused failures.

Four deliverables come out of the phase: a complete parameter inventory, a strategic rationale for the fixed and floating decisions, a flexibility matrix for contingencies, and a project ensemble, which is a family of related projects.

The checkpoint asks whether the researcher has fixed 1-2 meaningful parameters while maintaining flexibility, and it says to adjust a plan that is too rigid. The Meta-Framework's red flags mark the limits on either side of that range. More than 2 fixed parameters means the project is over-constrained, and zero fixed parameters means it is under-constrained. In both cases the researcher leaves Skill 4 and returns to Skill 1, the ideation stage.